A freelance bookkeeper wants Claude to know how she handles invoices, expense sorting, monthly summaries and late-payment reminders. Her plan is one giant instruction document covering all four jobs.

Custom skills fit her need, but one skill for everything is the wrong shape. A skill is a folder with a skill.md file of instructions, and it should stay focused on one workflow. Multiple focused skills compose better than one large skill, and Claude can use several skills together automatically.

She creates four separate skills: invoices, expenses, summaries and reminders. Each gets its own name and its own description saying what it does and when to use it, since Claude reads the description to decide when to invoke a skill. Skills are available on Free, Pro, Max, Ultra, Team and Enterprise plans, provided code execution is enabled.